Claude Platform's Models API is the programmatic way to learn what each model can do. For every available Claude model it returns three items: `max_input_tokens`, `max_tokens`, and a `capabilities` object. An application can read these fields at run time and decide from them which model to send a request to, with no hand-maintained table of model features to keep up to date.